**Only some betas are active on Google-managed Claude models**

If a request to Claude Models on Google Cloud (Google managed) names several experimental features and some of them don't take effect, count the beta headers. The platform reads just one, and any additional ones are ignored along with the betas in them. The fix is to merge the names with commas, which is also how several betas are sent on the Anthropic managed Google Cloud offering, Claude in Microsoft Foundry and Claude Platform on AWS. The merged request has a single line such as `anthropic-beta: feature1,feature2,feature3`.